When a colleague mentions Claude in a Slack channel and the reply shows up in the thread, the feature doing the work is Claude Tag. The name refers to Claude operating inside Slack the way a teammate would, responding when someone in the channel calls on it. A separate beta interface, the Claude Tag API, exists for managing how this behaves per channel and workspace, and only Claude Enterprise organizations can use it.